# Questions and Answers: AI Mindsets in an Organization

**What is a mindset in Claude Academy's AI fluency ecosystem?**
It is a belief about AI, covering what AI can and can't do and what place it has in a person's work. Mindsets are one of the ecosystem's three levers. The others are skills (the ability to complete complex tasks with AI) and access (what people can use).

**Why should a leader study them?**
People's appetite for experimentation depends on their mindsets. A leader who understands the mindsets in the organization knows where effort should go.

**How many are there?**
The tutorial "Building AI-fluent organizations" lists seven to look for. Because AI is changing quickly, that list should be treated as a working one.

**Does each person have one mindset?**
Often not. Holding several at the same time is common, and people move back and forth between them over time.

**Which one comes first if there is room for only one?**
Start with the third on the list: "today's AI is the worst you'll ever use." Those who truly believe it keep coming back to retest old assumptions and to try new things. Where the belief is absent, innovation stalls because people's picture of what AI is capable of stays frozen in time.

**Can a team be rated on the ecosystem?**
The ecosystem is not built for that. It isn't a rubric, there is no "good rating," and there is no finish line. Leaders use it as a framework for setting their AI strategy, with mindsets, skills and access treated as interconnected.